# How to run an FTO triage when no patent database is connected

The `fto-triage` skill, part of the ip-legal plugin in Anthropic's claude-for-legal repository, gives a structured first look at patents that might block a product. It is not a freedom-to-operate (FTO) opinion. When no patent database is connected, the skill directs Claude through these steps.

**1. Disclose the missing search.** The output must carry this exact statement:

> **No patent database search was run.** This triage did not hit Solve Intelligence Patents, USPTO Patents Full-Text, EPO Espacenet, Google Patents, PatSnap, or any other patent corpus. A structured search across the jurisdictions in scope is required before relying on this triage for any launch decision. The analysis below is limited to patents and applications the user has named or that come up in the conversation.

**2. Say where each patent came from.** Under the rule "Do not supplement silently," a patent the user mentioned is labeled as such, and one surfaced by a search is attributed to that search. Claude is told never to invent a patent number, supply a claim element the file doesn't support, or imagine an expiration date. Missing fee data gets a fixed note: "maintenance fee status not verified from search result — confirm in PAIR before relying on in-force status."

**3. Chart the claims anyway.** The claim-chart first pass is the core of the triage and still goes ahead. Claude selects the patents with the most plausible read on the product, usually the 2–5 with the closest technical mapping, and writes one chart for each independent claim. Every element gets a row, the preamble included, with three columns: the claim element, whether the product practices it (yes, no, possibly or depends on construction), and the basis for that answer.